The "Preferred browser" setting in Claude Cowork (Claude Desktop, Settings > Cowork) affects what tasks started on web or mobile need. When it is set to the built-in browser, those tasks use the browser in the desktop app, as long as the app is open and online. When it is set to Claude in Chrome, the extension for the user's own Chrome browser, those tasks use the extension directly. In that case the session has to be connected to a desktop, but the Claude Desktop app doesn't have to be open.